A head of content at a large retailer has watched an agent prototype complete its tasks well in a demo. Her engineers ask what is left to do before her writers and editors use it every day, and she suspects the answer is quite a lot.

AirOps described this gap for its Code w/ Claude 2026 session, "How AirOps chases friction to build AI products with Claude." In AirOps' framing, "Claude solved execution," but shipping agents into a specialized professional workflow like content marketing surfaces two harder problems. The first is making agents fit the workflow marketers already run. The second is engineering a harness that clears the enterprise quality bar.

She can turn that claim into two questions for her engineers. Does the agent fit how her marketers work today? Does the harness engineered for it meet the quality an enterprise expects?